To optimize token consumption, both the Bun port by Jarred Sumner and the Python-to-TypeScript port by Mike Krieger used an advisory pattern that combined multiple model classes. Claude Fable 5 handled key steps in both migrations, notably in that pattern. Anthropic wrote on July 16, 2026 that Fable 5 was then its most capable generally available model, and that it and Claude Opus 4.8 are especially good at delegating, directing, and verifying parallel subagent workstreams while finding several paths to a stated goal.